**Is the market-data connector idea only aimed at bond desks?**

It isn't limited to fixed income. Anthropic's guide "The AI Investment Firm" gives three examples of cross-asset questions that traders can ask Claude, each from a different kind of desk. A fixed-income desk can request bond relative value under a rate shock. A digital-asset desk can ask about funding rates and on-chain liquidity. An event-contract desk can compare pricing across venues. In this use case, Claude pulls prices through market-data connectors, runs the calculations in code with the pricing tools, and writes up the result for the trader who asked in plain language.